`global.anthropic.claude-opus-5-6` identifies Claude Opus 5.6 on Amazon Bedrock (bedrock-runtime), the one platform where its ID differs. The other five use `claude-opus-5-6`: the Claude API, Claude Platform on AWS, Microsoft Foundry, Claude Models on Google Cloud (Google managed) and Claude Models on Google Cloud (Anthropic managed). Microsoft Foundry adds a condition, because there the model requires the **Hosted on Anthropic** hosting option.